**Reading a full organization tree without per-organization keys**

Linked organizations under a parent do not each need their own credential for Claude Compliance API reads. Data from all of them is returned to one Compliance Access Key, provided that key covers the parent organization. To confirm what a given key can see, ask for the organizations it covers; the answer arrives ordered from the earliest `created_at` to the latest. The endpoint that gives this answer is List organizations.